Say a task requires Claude to run JavaScript in a page, your executor supports that, and the browser session contains no credentials. That last condition matters because the script would have the page's full privileges. The Claude API's browser use tool keeps this action off until the request opts in by setting `enabled` to `true` for `javascript_exec`. The setting lives in the toolset entry's `configs` field: `{"type": "browser_toolset_20260801", "configs": {"javascript_exec": {"enabled": true}}}`.